**Self-test: migrating Claude API calls out of Managed Agents `limited` sandboxes**

These exercises cover Claude Managed Agents (beta) and its `limited` cloud sandboxes. Answers follow each item.

**1. Match each string to a credential type:** `fdrl_`, `ANTHROPIC_WORK_SECRET`, `sk-ant-`.

`fdrl_` points to Claude API access tokens, as do `ANTHROPIC_AUTH_TOKEN` and `ANTHROPIC_PROFILE`. `ANTHROPIC_WORK_SECRET` and `ANTHROPIC_ENVIRONMENT_KEY` mark self-hosted worker credentials. `sk-ant-` sits with `ANTHROPIC_API_KEY` and `claude_code/routines` in the group for API keys and Claude Code routine tokens.

**2. A developer searched only the repositories. What was missed?**

Other files, agent prompts and deployments that the sessions use, plus vault credentials, which need checking for API keys from any Claude organization.

**3. An unlabelled API key turns up, and it isn't a routine token. How is its owner found?**

Call the Claude API with it from outside the sandbox and read the `anthropic-organization-id` response header. Compare that with the Organization ID, in the Claude Console's Organization settings, of the organization running the session. A mismatch means another organization owns it, unless the owner is one of your trusted organizations.

**4. Order these steps:** remove keys, list calls, search again, find keys, move calls, check owners.

Find the keys and the code using them, check owners, list the calls, move them, remove other organizations' API keys from every place searched, and search again to confirm that no listed call or foreign API key is left.

**5. The session's organization is on Claude Platform on AWS. Can it trust the key's owner instead?**

No, it must move the calls. The trusted organizations list is also unavailable with HIPAA readiness turned on, on Claude Models on Google Cloud (Anthropic managed), and for K-12 schools or districts.